The Groups, Roles, and Models pages in Claude Enterprise organization settings share one requirement for members whose role is set to "Custom": the Identity & Access admin permission, at either View or Manage. The Models page holds the default model and model access. With View, the member sees these three pages with controls disabled or read-only. With Manage, the member has read and write access, and since that includes editing their own role, it is meant for trusted security and IT administrators.